**`blocked_domains` as a subtraction from the session agent's allow list**

`blocked_domains` lists hosts that `web_search` or `web_fetch` can never reach. When an agent in the `predefined_agents` list of `subagents` sets it in a Claude Managed Agents (beta) multiagent session, the `allowed_domains` of the session's agent still apply to that listed agent, and the blocked hosts are removed from what they permit. With `example.com` allowed by the session's agent and `forum.example.com` blocked by the listed agent, that agent can fetch `docs.example.com` but not the forum, and hosts outside `example.com` stay closed.